A consultant named Ingrid moved to her new laptop, then kept editing a client deck on the old one. She exported and imported once more, yet the deck on the new laptop still shows the earlier slides, and the last screen listed it under **Artifacts already on this computer**.

An import into Claude Desktop on third-party (3P) doesn't update a design or slide deck that is already on the new device, even if it changed on the old device. To replace it, Ingrid deletes the deck under **Artifacts** on the new laptop and imports the same file again.

She should check the new laptop's version before deleting. The delete also removes the deck's comments and any changes she made on the new device, and an export leaves out comments on designs and decks. Moving designs and decks needs Claude Desktop 18.19841.0 or later on both devices.